**Any downside to piling anti-leak measures onto my Claude prompt? More protection seems strictly better.**

There is a cost. A prompt leak is the exposure of prompt content you wanted to keep hidden, and measures against it add complexity. That added complexity can degrade the model's performance. The evaluation data in the Claude Cookbook's retrieval augmented generation guide, published July 2, 2024, framed the decision as a balance between two factors: the risk of a prompt leak, and the performance degradation that the extra complexity may cause.

So for each protective measure you consider adding to a Claude prompt, weigh how much leak risk it removes against how much it could hurt performance on the task the prompt was written for.